### Archived cloud sessions don't take new messages

After a Claude Code cloud session is archived, sending to it from your terminal no longer works, so the work should continue in a newly started session. A command like the following is rejected when the ID belongs to an archived session:

```bash
claude -p "your message" --cloud <session-id>
```

Claude Code explains the rejection with `cloud session <id> is archived and cannot accept new messages`.